**Server-side classifier review without a verdict**

Server-side classifier review applies to Claude Code auto mode, the permission mode in which a classifier model reviews Claude's actions instead of you. Under this kind of review, a response from the server may arrive with no safety verdict on the action. If such responses come repeatedly, Claude Code can stop the turn. This is the "no verdict from the server" fallback case of auto mode.